Priya is building the chat screen for an inbox assistant. Her prototype reports failures inconsistently: some button clicks throw, some return a bare string, and some return nothing, so her display code has a branch for each.

The error handling in the Actions Specification (v2) of the email-agent demo, part of the anthropics/claude-agent-sdk-demos repository, gives her one pattern. An action is a one-click operation built from a template, which pairs a parameter schema with a handler function. Three error cases are covered: an invalid template, missing or invalid parameters, and an error in the handler. All three return a result object with `success: false` and an explanatory `message`, as in this TypeScript for the handler case:

```typescript
return {
  success: false,
  message: `Action failed: ${error.message}`
};
```

The other messages begin `Template "${templateId}" not found.` and `Invalid parameters:`. Priya checks `success` and shows `message`.